An IT administrator is about to update the legal team's plugins. A privacy attorney stops him, afraid that the setup she spent time on will be wiped, and asks where her answers are kept.

For Claude for Legal's `privacy-legal` plugin, the configuration, called the practice profile, is stored in this file:

```
~/.claude/plugins/config/claude-for-legal/privacy-legal/CLAUDE.md
```

That file survives plugin updates, so the update can go ahead. The plugin's `cold-start-interview` skill wrote this CLAUDE.md when she ran setup, drawing on her interview answers and on the seed documents it read: the team's privacy policy, its DPA (data processing agreement) template and a reference PIA (privacy impact assessment).